Marta runs operations for a company that bottles mineral water, and the machines on her lines report to IronFlock in the cloud. She uses Claude for much of her daily work and wants it to reach that cloud account, so that she no longer has to copy information across by hand.

The IronFlock plugin, listed in the Claude marketplace at https://claude.com/marketplace/plugins/ironflock, makes that link. A plugin is an addition that extends what Claude can work with, and the listing describes this one in its first line: "Connect Claude to IronFlock in the cloud with browser sign-in." The target of the connection is the cloud version of IronFlock, and the method of access is signing in through a web browser. For Marta, this means finding the IronFlock plugin in the marketplace and completing the sign-in in her browser.